Credential locations that the Claude Code sandbox hides by default can't be re-opened from project or local settings. An entry in either file that points at one of those locations, or at anything within one, is ignored. This is a scope limit on `sandbox.filesystem.allowRead`, a key that user, project, local and managed settings all accept for making blocked paths readable to sandboxed commands again.